**Can't find a `setup` image or an `mcp-proxy` image for the Claude Enterprise MCP tunnel. Am I missing something?**

Nothing is missing, because neither one ships as its own image. The tunnel stack consists of two images:

- `tunnel-gateway` runs the setup component and also `mcp-proxy`, the stack's own proxy.
- `tunnel-client` is the image for the tunnel client.

When you prepare images for a forward proxy that intercepts TLS, those two names are the only candidates. For example, if the setup component's connections to Anthropic are inspected, the image that has to trust the forward proxy's certificate authority (CA) is `tunnel-gateway`. Keep in mind that `mcp-proxy` and your network's forward proxy are separate things.